Ten feature areas of the JIRA-like app Canopy get their own end-to-end test. Some concern how work is organized: Kanban drag and drop, epics with child issues, sub-tasks, and customized board columns. Others concern finding and reviewing work: search and filters, comments with the activity log, and reports with the dashboard. The rest are keyboard navigation, data export and import, and persistence of theme and preferences. Together these are scenarios 3 to 12 of the `final_integration_test` in `prompts/canopy/BUILD_PLAN.md`, part of the archived anthropics/riv2025-long-horizon-coding-agent-demo repository.